Extracting a timestamp or offset from a paging string, or building one by hand, is unsafe with Anthropic's Compliance API. No stable internal format exists to depend on, and parsing logic will break with no advance warning. The supported handling is to return the exact string that the previous response delivered. This rule applies to both kinds of pagination value, cursors and page tokens, which are opaque strings.